**I think the last seven tasks in the single-agent-loop-kit golden eval are regression checks rather than domain coverage. Is that right?**

Yes. In the support-desk example of Anthropic's single-agent-loop-kit, `evals/golden.jsonl` splits its nineteen tasks into two groups. Tasks t01 to t12 cover each domain that the support desk handles. The remaining seven, t13 to t19, carry the tag `break-check`, and their purpose is to notice when a change breaks something. Since the kit scores every change on the same eval before and after, the `break-check` tasks are the ones included specifically to reveal damage from a change.